**When a bad token takes down the public tools too**

Dimitra maintains a bookshop connector for Claude. Whenever a visitor arrives with a malformed token, even the anonymous catalog search fails with a server error, and nobody is asked to sign in again. Her JWT library throws on bad input, and she let the exception escape.

Her MCP server uses lazy authentication, the pattern where Claude calls public tools right away and requests OAuth sign-in only for protected ones. In Anthropic's example Express server (TypeScript), the token check is the function `isTokenValid()`, called on every `POST /mcp` request. When that function throws, the example answers `500`, public tools included. Claude begins sign-in only on a `401`, so a `500` never leads there.

Dimitra's check should return `false` for every token that fails verification instead of throwing. It should also refuse any token that was issued for another service.